A medical assistant at a geriatric practice reads a Medicare patient's note. The history says the patient once discussed end-of-life wishes and had a depression screen last year. Today's entry documents an alcohol screening. She asks which of these can be billed.

Only today's service qualifies under the procedure-coding skill in Anthropic's anthropics/healthcare repository. The skill groups Medicare preventive and screening services under G0-codes, part of HCPCS Level II, whose codes are one letter plus four digits. Its examples are the annual wellness visit, advance-care-planning, depression or alcohol screening, and diabetes prevention. It tells Claude to code one only when the note documents that the specific service was performed at this visit, and not when the topic appears in history.

The alcohol screening goes on her list. The earlier advance-care discussion and last year's depression screen appear only in history and stay off.